"Just give me everything in AWS for an hour," a contractor asks. He is wiring up a craft brewery's label-copy generator and has to sign in to the Claude Console, add the brewery's encryption key, and confirm that it appears. The account owner would prefer to grant named actions.

For customer-managed encryption keys (CMEK) on Claude Platform on AWS, each task maps to permissions on the IAM principal that the contractor signs in with:

| Task | IAM actions |
| --- | --- |
| Sign in | `aws-external-anthropic:AssumeConsole` |
| Add a key | `aws-external-anthropic:RegisterKey` |
| View keys | `aws-external-anthropic:ListKeys` and `aws-external-anthropic:GetKey` |

Viewing takes both `ListKeys` and `GetKey`. These four actions stop short of attaching the key to a workspace, which has separate permissions. They are also in addition to the **Admin** role in the Claude Console, which CMEK setup requires.